Hosted on Azure, one of the two hosting options of Claude in Microsoft Foundry, splits data handling by whether the data holds prompt or completion content. Anthropic processes prompts and completions on Azure infrastructure and stores retained content there too, including content that its safety systems flag for Anthropic to review. Operational data with no prompts or completions in it goes to Anthropic's systems outside Azure. Safety classifier scores, identifiers, and usage and billing data are examples of that second group.